**Q: Staging runs a model older than Claude Opus 4.8, and we only ever see pauses around server tool activity. Production on Claude Opus 5 pauses in long text too. Bug?**

That difference is expected. On the Claude API, Resumable Messages (beta, header `resumption-2026-10-08`) are supported by Claude Opus 4.8 and by Claude 5 and later models. Earlier models accept a request that enables the feature, but they can pause only directly after a server tool call or result. Your staging model therefore has no pause point in the middle of a long stretch of text.

To test the behavior that production gets, move staging to a supported model, such as Claude Opus 4.8 or Claude Opus 5. If either environment runs on a cloud platform, check its model list, since it might support fewer models.